**Checking out part of a marketplace with no submodules**

A Claude Code user or administrator can get a marketplace checkout that contains just a named set of directories. In such a checkout no git submodules are fetched at all, on releases older than v2.1.295 as well as on newer ones. There are two routes to it: add the marketplace with `--sparse`, or have the marketplace's source object set `sparsePaths`.